Unblocked's Claude marketplace listing makes an argument about what coding agents lack. Such agents know the code, it says, but four things escape them: why the code was written that way, which of two conflicting docs is current, what a ticket decided, and what production is doing right now. Unblocked calls this missing knowledge "organizational understanding" and says that it gives this understanding to the agents.